A team lead, Oksana, committed a project setting so that Claude Code could open a sibling documentation folder. It worked for her, yet a new hire who had just cloned the repository reported that Claude had no access to the folder.

Her entry used `permissions.additionalDirectories`, which gives Claude file access beyond the starting directory:

```json
{
  "permissions": {
    "additionalDirectories": ["../docs/"]
  }
}
```

Entries in a project's `.claude/settings.json` take effect only after the person accepts the workspace trust dialog for that folder, just as `allow` rules do. The new hire needs to accept that dialog.

The key is valid in any settings file (user, project, local or managed), though project and local entries come with limits on the sandbox write access they give. For a single session, the `--add-dir` flag or the `/add-dir` command adds directories alongside the key.